**Q: We planned a migration off Claude Sonnet 5 to dodge the 50% price hike. Is that work still needed?**

Not for that reason, since the hike has been called off. Claude Sonnet 5 stays at $2 per million input tokens and $10 per million output tokens, in USD, and that is now its standard price.

Your plan reflects the launch announcement, which described $2/$10 as introductory pricing through August 31, 2026, with an increase to $3/$15 per million input/output tokens scheduled for September 1, 2026. That increase will not occur.

For forecasting, a month with 10 million base input tokens and 2 million output tokens on Claude Sonnet 5 comes to $20 plus $20, or $40. At the cancelled rates, the same usage would have cost $60.